A request to the Claude API may mix a PDF, a plain text document and a search result, and the C# SDK tells their citations apart by type. When Claude quotes plain text, the citation arrives as a `CitationCharLocation`. A quote from a PDF comes back as a `CitationPageLocation`, and one from a custom content document as a `CitationContentBlockLocation`. Citing a `search_result` block yields a `CitationsSearchResultLocation`. Code that reads citations therefore needs a branch for each kind of input that the application sends.